**Third-party security cookies that Anthropic treats as necessary**

Some security on Anthropic websites comes from cookies set by outside companies, and Anthropic places them in its Necessary category, which visitors cannot refuse. Google contributes an assortment of functionality and security cookies on .google.com whose lifespans vary. From Cloudflare come a 30-minute cookie named `__cf_bm` and a 1-year cookie named `cf_clearance`. Stripe's contribution, also lasting 1 year, is `__stripe_mid`.